**Say I'm giving Claude a weather lookup tool that can't do anything without a place name. How would the arguments be described?**

For a `get_weather` tool, the `input_schema` (the JSON schema that describes the arguments) is an object with one string property named "location", and that property is marked as required. In a Python schema dictionary it looks like this:

```python
"input_schema": {
    "type": "object",
    "properties": {
        "location": {"type": "string", "description": "..."}
    },
    "required": ["location"]
}
```

Putting "location" in the `required` list is what makes it mandatory. Replace the placeholder with a detailed description of the argument. The `input_schema` sits in the tool specification next to the tool's `name` ("get_weather") and its `description`.